**Q: Formulas for the valuation multiples in the comps-analysis skill?**

Anthropic's comps-analysis skill (market-researcher plugin, financial-services repository) gives five spreadsheet formulas for a comparable company analysis. Three are core multiples that it says to always include, and two are optional multiples to include if data is available. EV is Enterprise Value, LTM means last twelve months, and FCF is free cash flow.

```excel
// Core multiples - always include these
EV/Revenue: =[Enterprise Value]/[LTM Revenue]
EV/EBITDA: =[Enterprise Value]/[LTM EBITDA]
P/E Ratio: =[Market Cap]/[Net Income]

// Optional multiples - include if data available
FCF Yield: =[LTM FCF]/[Market Cap]
PEG Ratio: =[P/E]/[Growth Rate %]
```

The two EV multiples divide Enterprise Value by LTM figures, while P/E divides Market Cap by Net Income. FCF Yield has Market Cap as its denominator.